Keeping strict control over educational quality and safety while still allowing dynamic, engaging interactions is the reason Chief AI Scientist Ran Liu gives for preparing tutor replies in advance. Claude is used offline to pre-generate and carefully review possible responses, and after each student turn the tutor picks from a curated set containing dozens of them. Liu calls this a "closed-loop system," and Anthropic's case study on Amira Learning presents it as the way the Amira reading tutor responds to students.